**Q: Do all inference providers in the Claude apps gateway take the same keys? I need a cheat sheet.**

They differ by provider. `upstreams` in `gateway.yaml` lists where the Claude apps gateway sends inference, and example entries for six providers look like this:

```yaml
upstreams:
  - provider: anthropic
    auth:
      api_key: ${ANTHROPIC_API_KEY}
  - provider: bedrock
    region: us-east-1
    auth: {}
  - provider: mantle
    region: us-east-1
    models: [claude-opus-4-8, claude-opus-4-7, claude-haiku-4-5]
    auth: {}
  - provider: anthropicAws
    region: us-east-1
    workspace_id: wrkspc_...
    auth:
      api_key: ${ANTHROPIC_AWS_API_KEY}
  - provider: vertex
    region: us-east5
    project_id: example-prod
    auth: {}
  - provider: foundry
    resource: example-foundry
    auth: { use_azure_ad: true }
```

In these entries `anthropic` and `anthropicAws` authenticate with `auth.api_key`, while `bedrock`, `mantle` and `vertex` use an empty `auth: {}`. `foundry` names a `resource` and sets `use_azure_ad: true`. `mantle` adds a `models` list, `anthropicAws` a `workspace_id`, and `vertex` a `project_id`. Keep only the providers you use.